**When retrying or installing the Claude GitHub App doesn't help**

Retrying a command doesn't link a GitHub account to your Claude account, and installing the Claude GitHub App doesn't either. Those were nonetheless the two suggestions Claude Code gave, prior to v2.1.268, to someone starting a cloud session from a local repository with a missing or expired GitHub connection. It presented the problem as the Claude GitHub App check failing temporarily. The condition behind that older report is the one now labeled "GitHub isn't connected to your Claude account".